`max_tokens` on the Claude API can go above the 64,000 recommended for agentic work. Where a single cut-off attempt is costly, raise it as far as the model's maximum output. A response that hits the cap ends mid-thought with `stop_reason: "max_tokens"` and counts as a failed attempt, which is the loss that the extra room guards against. Stream responses when the cap is set at 64,000 or higher. A value recommended in the model's section of the Effort parameter documentation replaces the 64,000 figure.